**An in-place edit that `/rewind` does not restore**

When `/rewind` in Claude Code leaves a file change in place, that change may have been made through Bash, because Bash edits are not restored by a rewind. One more command joined that group on October 22, 2026. Version 2.1.309 dropped the simulated file-edit preview for in-place stream edits and instead showed the ordinary Bash prompt, then executed the command unmodified. The command affected was `sed -i`.